`actor_outside_organization` is an optional boolean (or null) on the `claude_artifact_commented` activity, which records comment activity on a published Claude artifact and is returned by the Claude API endpoint `GET /v1/compliance/activities`. It is true when the person who acted belongs to a different organization than the artifact's owner organization. One example is someone invited by email who accepted commenter or editor access. Older events do not include the field, and its absence should be treated as false.